The review-contract skill in Anthropic's Legal Productivity Plugin names five key review points for a contract's data protection terms: the DPA (data processing agreement) requirement, processing terms, sub-processors, breach notification and cross-border transfers. Confidentiality has four, which are scope, term, carveouts and return/destruction obligations. Representations and warranties have three, namely scope, disclaimers and survival period.